**Models API**

The Models API is the part of the Claude API that lets a developer query a Claude model's limits and capabilities from code. An application that works with a model such as Claude Opus 5.6 (`claude-opus-5-6`) can ask the Models API for this information programmatically. The reference page for listing models is at https://platform.claude.com/docs/en/api/models/list.